**Is there a screen reader option in Claude Code?**

*I use a screen reader and would like plain text from Claude Code. Is there a switch for that?*

Claude Code 2.1.208 (July 14, 2026) added screen reader mode, a plain-text rendering for screen reader users. It is opt-in, and there are three ways to turn it on. You can launch with a flag:

```bash
claude --ax-screen-reader
```

You can set the environment variable `CLAUDE_AX_SCREEN_READER=1`. Or you can add this to your settings:

```json
{ "axScreenReader": true }
```

Version 2.1.210, released the same day, extended the mode so that it announced permission mode changes aloud when you cycle modes with Shift+Tab.